The `license` field in a Claude plugin's manifest, `plugin.json`, is one of two ways to meet the license requirement of Anthropic's plugin directory. The other is a `LICENSE` file in the plugin folder. Either one is enough, and validation blocks a plugin that has neither. A manifest satisfies the requirement with a line such as this:

```json
"license": "MIT"
```